Token charts for a birdwatching field-guide chatbot go flat at every point where a long chat gets condensed, as if those calls consumed nothing. The logger reads only the top two numbers in `usage`.

With on-demand compaction, a Claude API beta behind the `compact-2026-09-04` header, the summarization's tokens are reported in `usage.iterations`. Anthropic's example response from `claude-opus-5-6` shows the pattern:

```json
"usage": {
  "input_tokens": 0,
  "output_tokens": 0,
  "iterations": [{ "type": "compaction", "input_tokens": 144, "output_tokens": 276 }]
}
```

Both top-level counts are zero there, while the entry of type `compaction` records 144 input tokens and 276 output tokens. To chart these calls correctly, the logger should read the counts from that entry whenever a response comes back with `stop_reason` `"compaction"`.